**How many analysis skills come with Anthropic's bio-research plugin, and what are they called?**

Five. The plugin's `start` skill, which orients a researcher new to the plugin, has Claude list them in its third step: Single-Cell RNA QC, scvi-tools, Nextflow Pipelines, Instrument Data Converter and Scientific Problem Selection. The first two deal with single-cell data, Nextflow Pipelines runs nf-core pipelines, Instrument Data Converter converts lab instrument output to Allotrope ASM format, and Scientific Problem Selection helps with choosing research problems. These skills are listed separately from the plugin's MCP servers (its data source and tool integrations), which Claude checks in the step before.